**Q: We run services in Go, Java and C#. Before I plan a move to message threads, what are the minimum SDK releases? Can older ones at least pass `thread` manually?**

Older releases lack the parameter too. For message threads (a Messages API beta), the thread helper, the `thread` request parameter and the tool runner's `thread` option arrive together, in these releases or later:

| Language | Minimum release |
| --- | --- |
| Python | `anthropic` 2.2.0 |
| TypeScript | `@anthropic-ai/sdk` 1.2.0 |
| Go | `github.com/anthropics/anthropic-sdk-go/v2` v2.2.0 |
| Java | 3.2.0 |
| C# | `Anthropic` 13.2.0 |
| PHP | 1.2.0 |
| Ruby | 2.2.0 |

For your stack, that means Go v2.2.0, Java 3.2.0 and C# 13.2.0. Check each service's installed version, since reaching the minimum may involve a major-version upgrade.